**Which Claude API tools add no caching rules of their own?**

Several tools change how the Claude API prompt cache behaves. Toggling web search or web fetch invalidates the system and messages caches, and screenshot presence in computer use or browser use affects the messages cache. A coding agent that edits files, runs commands and keeps notes has no such tool-specific rule to plan for. The three tools it would use (text editor, bash and memory) are all standard client tools with no special caching interaction.